Marco builds software for a chain of bicycle shops. Thousands of customers will chat with an assistant that checks stock, books repairs and looks up orders, and his two developers also want help with their routine programming. He wonders which model is intended for this mix.

Claude Sonnet 5.5 fits the description Anthropic gives it: a "High-performance model for coding and agents." Anthropic lists it for everyday coding and developer loops, and for customer-facing agents and multi-tool workflows at scale. Claude Platform pricing for Sonnet 5.5 is $2 / MTok for input and $10 / MTok for output, where MTok means a million tokens. Prompt caching costs $0.10 / MTok for reads and $2.50 / MTok for writes, and those cache prices assume a 5-minute TTL (time to live). Five MTok of uncached input plus one MTok of output would cost Marco $20.